A designer named Sofia wants to liven up her proposal in a Model Context Protocol (MCP) discussion. She has generated an illustration with an AI image tool and is thinking about adding a short AI-made video with synthetic narration, each clearly captioned as AI output.

She should leave them all out. The MCP AI Contribution Policy prohibits posting AI-generated multimedia. It names images, audio and videos, and the list is not exhaustive, so other AI-generated media are covered too. A caption makes no difference, since the prohibition holds whether or not AI use is disclosed. The project's reason is that it is simply not the right place for such material. Posting it can result in a ban from the `modelcontextprotocol` organization and its community spaces, up to and including a permanent one.